A new Claude Managed Agents session cannot point to every agent or environment that has ever existed: one state puts these resources out of reach, and that state is permanent. Any agent or environment still needed for future sessions must therefore be kept out of it. The operation that causes this lasting loss of availability is archiving.